# Code review: adding OpenTelemetry to a Rust service that calls Claude

**Pull request:** "Trace Anthropic SDK calls." The service has no OpenTelemetry dependencies so far. The author proposes this setup script:

```bash
cargo add anthropic
cargo add opentelemetry opentelemetry_sdk opentelemetry-stdout
```

**Comment on line 1.** For tracing, the Anthropic Rust SDK is installed together with its OpenTelemetry Cargo feature, `opentelemetry-0_33`. This line omits the feature. Please pass it with `--features`.

**Comment on line 2.** These are the right three crates for a service that doesn't use the OpenTelemetry SDK yet, and `opentelemetry-stdout` supplies the console exporter for printing spans. The problem is that no versions are given. The crates have to be on the version that the feature's name contains. Since `0_33` in `opentelemetry-0_33` stands for 0.33, each crate needs `@0.33`.

**Suggested replacement:**

```bash
cargo add anthropic --features opentelemetry-0_33
cargo add opentelemetry@0.33 opentelemetry_sdk@0.33 opentelemetry-stdout@0.33
```

**Comment on the description.** It says, "Once this merges, the Anthropic SDK will send spans to our observability platform." That assigns the delivery to the wrong component. A span, the OpenTelemetry record of one SDK request or tool use, is emitted by the Anthropic SDK within our own service. Getting it to the platform is the job of our service's OpenTelemetry exporter. A console exporter prints spans, so reaching the platform means replacing it with an OTLP exporter that points there. Please reword the description and track the exporter swap as a follow-up.

**Status:** changes requested.